**Checking whether Claude Code picked up the Mantle setting**

Setting a variable does not guarantee that the running Claude Code process received it. To verify that Claude Code sees `CLAUDE_CODE_USE_MANTLE`, the variable for Amazon Bedrock's Mantle endpoint, look for the text `Amazon Bedrock (Mantle)`. Its absence means one specific thing: the process never got the variable. The place to look for that text is the output of the `/status` command in Claude Code.

```text
/status
```